**When Attest cannot be clicked**

A member opens the dialog box for an attestation on the claude.ai Security posture page, finds **Attest** unavailable, and sees a notice about a comment both there and on the attestation. A page reload followed by another attempt is the right opening move, while clearing the attestation is the wrong one. The notice that matches this pattern reads "This attestation may have a comment that couldn't be loaded."